No paid database tier is needed to try the Claude Cookbook's fraud-review agent for Claude Managed Agents. Vector, full-text, hybrid `$rankFusion` and graph traversal queries all work on a free MongoDB Atlas M0 cluster. The prerequisites come to three items: Python 3.11 or later, an Anthropic API key for API access, and an Atlas cluster. The notebook finds the cluster through its SRV connection string, which is set as `MONGO_URI`.